Interface tests for a crossword-hint app run on simulated iPhones. Every test that asks Claude for a hint fails to authenticate there, although the feature works on the testers' real phones.

The app authenticates with App Attest, Apple's service for proving that an installation is a genuine build, which Anthropic accepts in exchange for a Claude API access token. App Attest requires a physical device. The Simulator cannot perform it, and neither can hardware without a Secure Enclave.

For development in the Simulator, the app should authenticate to the Claude API with an API key instead. The team keeps App Attest for builds that run on physical devices with a Secure Enclave, where it works through the Claude for Foundation Models Swift package. That package is in beta and requires the OS 27 betas.